**I'm moving a Claude Managed Agents setup from the Claude API to Amazon Bedrock. I never set permission policies, so the agent toolset will keep running unchecked as before, correct?**

No, the defaults differ. On the Claude API, the agent toolset defaults to `always_allow` (calls run with no check) and MCP toolsets default to `always_ask` (each call waits for your approval). On Amazon Bedrock, where Managed Agents is also in beta, an agent toolset or MCP toolset that a request sends with no permission policy gets `auto`, under which the server decides whether to allow the call, deny it, or ask you. Where `auto` isn't available, the toolset gets `always_ask`. Either way, calls may now come back as `ask` and need a `user.tool_confirmation` from your client.